No JavaScript runtime has to be installed in order to evaluate a Claude app with the Claude API skill. On a machine with neither `node` nor `bun`, such as a typical Python-only setup, the eval runner is written in whatever language the project uses. Its output must still take the standard shape: rows in `results.jsonl`, a transcript per case and repetition at `traces/<id>_rep<k>.json`, an `errors.jsonl` file, and `baseline` / `v<N>` directories. The field reference to follow is `shared/evals/report/SCHEMA.md`.